**Claude was reminded to push, but nothing arrived**

Aisha, a mobile developer, sees Claude get told to commit and push at the end of a cloud session. Claude tries, the turn ends, and the branch is still missing from the remote. She expected a second reminder.

Her team runs Claude Code sessions in a self-hosted environment, a public beta for Team and Enterprise plans, with the reference Stop hook `stop-hook-nudge.sh` on the runner. That hook runs when Claude finishes responding, and it prompts at most once per turn. If the commit or the push fails after the prompt, the turn still ends.

To diagnose it, Aisha reads back through the session for git's error and fixes what that error names. The hook only prompts Claude, so the commit also depends on a git identity (`user.name` and `user.email`) and the push depends on push credentials, both set up by whoever operates the runner.